**Briefing: Tomba MCP Server in the Claude marketplace**

Tomba MCP Server is a plugin listed in the Claude marketplace on claude.com. Its one-line description reads "MCP server for Tomba email finder and verification API," and the listing carries an "Add to Claude" link.

**What it connects to.** According to the listing, the server integrates with the Tomba.io API. Through that integration it provides tools for three kinds of work:

- finding email addresses and verifying them
- enriching contact information
- discovering phone numbers

The short description mentions only email finding and verification, so the fuller text is where contact enrichment and phone number discovery appear.

**What it offers.** Tools are one of three things that the plugin supplies. The listing says that the server offers a variety of tools, resources, and prompts, although only the tools are named individually.

**What it is meant for.** The stated purpose of those tools, resources, and prompts is to help users apply Tomba's capabilities to three uses: lead generation, email verification, and contact enrichment. Two of these uses repeat functions that the API integration provides directly, namely verifying addresses and enriching contacts. Lead generation appears only among the intended uses, while phone number discovery appears only among the functions of the tools.